`anthropic.Int(10)` supplies the value for the `Limit` field of `anthropic.BetaOrganizationUserListParams` in the Go SDK. That struct carries the parameters for listing members through the Claude Admin API (organization management), and other Admin API parameter types in Go follow the same naming pattern. One method name also differs by language: Go fetches organization info with `client.Beta.Organization.Get(ctx)`, where Python calls `.retrieve()`. Both SDKs have the Admin API in releases from August 26, 2026 on.

```go
params := anthropic.BetaOrganizationUserListParams{Limit: anthropic.Int(10)}
```